A support operations analyst has been asking colleagues to tag each of their Claude sessions in a spreadsheet by the product line it concerned, so that he can tally the results. Few people keep it up.

Custom insights in smart reports do this kind of tally. Smart reports are a Claude Enterprise feature, off by default, that analyzes a sample of a team's transcripts. A custom insight is a question the organization adds, which Claude answers for every analyzed session. The analyst's question about product lines can be chosen as a custom insight when the report is created.

In the finished report, the Custom insights section shows the answers. Each answer displays its share of sessions and its share of spend, and selecting a bar brings up the sessions behind it. The counts describe the sampled sessions within the report's scope.